# Worked example: reading one activity from the Compliance API

Activities in the Claude Compliance API are listed with this call:

```bash
curl https://api.anthropic.com/v1/compliance/activities \
    -H 'anthropic-version: 2026-10-21' \
    -H "Authorization: Bearer $ANTHROPIC_COMPLIANCE_API_KEY"
```

In a sample 200 response, where most values are placeholders, the `data` array holds a single element:

```json
{
  "actor": {
    "api_key_id": "api_key_id",
    "ip_address": "ip_address",
    "user_agent": "user_agent",
    "type": "api_actor"
  },
  "decision": "blocked",
  "id": "id",
  "abuse_session_id": "abuse_session_id",
  "created_at": "2019-12-27T18:11:19.117Z",
  "organization_id": "organization_id",
  "organization_uuid": "organization_uuid",
  "type": "abuse_decision_received"
}
```

Start with the outer `type`. The value `abuse_decision_received` means that an external anti-abuse service reported a consequential decision about a sign-in or sign-up attempt. Here `decision` has the value `"blocked"`, and `abuse_session_id` appears alongside it. The remaining top-level fields of this activity are `actor`, `id`, `created_at`, `organization_id` and `organization_uuid`, which makes eight in all.

Next comes the nested `actor` object, which has a `type` of its own. The value `"api_actor"` marks an API actor, shown with three more fields: `api_key_id`, `ip_address` and `user_agent`. The API actor is only one of the possible actor shapes; `UserActor` and `UnauthenticatedUserActor` are others. The two `type` keys answer different questions: the outer one names the event and the inner one names the kind of actor.

Finally, `created_at` is a string, not a number. The value `"2019-12-27T18:11:19.117Z"` shows its form: a date, the letter `T`, a time with three fractional digits, and a closing `Z`.